A game studio generates dialogue for side characters through the Claude API and tests several models on the same scenes. Its results spreadsheet has one cell labelled "price per token", and every row multiplies its total tokens by that cell. The shortcut prices every model and every kind of token alike, so the cost column cannot be trusted to rank the options.

Cost in an eval, a scored run over fixed test cases, should never come from a flat assumed rate. For each row, the studio takes the tokens recorded from the response's `usage` block (input, output, cache-read and cache-write) and prices them at the rates of the model that row actually ran on, including that model's cache rates. The `model` value in the response shows which model served the request.